A backend developer reviews her team's repository with an agent every week, and each time she pastes last week's report into the prompt so the agent knows what it already flagged. Session resumption in the Claude Agent SDK removes that step: a resumed run starts with the earlier findings and everything the reviewer read already loaded.

The Claude Cookbook recipe "Build a scheduled repository reviewer" (Python, published August 26, 2026) hands the first run's `session_id` to the follow-up, together with the follow-up output schema. `run_review` is the recipe's own helper; the SDK option for resuming is `ClaudeAgentOptions(resume=...)`.

```python
second = await run_review(
    repo=REPO_DIR,
    label="run-2",
    prompt=FOLLOW_UP_PROMPT,
    schema=FOLLOW_UP_REVIEW_SCHEMA,
    max_turns=FOLLOW_UP_MAX_TURNS,
    resume_session_id=first.session_id,
)
```

Here `first` is the outcome of the first review. In the recipe's recorded run, both reviews reported the same session id, `2d83a97b-27ff-403e-a067-2fb5b6474d9b`.